**`stop_details.category` and `model` as a logging pair**

`stop_details.category` gives a Claude API refusal's category, and recording it with `model` for each refusal shows which prompts and models produce them. The category field's name varies by SDK language:

```text
Java, PHP:  stopDetails.category
C#, Go:     StopDetails.Category
```

A log should allow for `null`, the value the category has when a refusal maps to no named category.